A school district's hardware technician has hundreds of desk phones to register, keep on current software and give consistent button layouts. The schools are Zoom sub accounts, and she wants to know whether an automation can handle the hardware under a single permission.

Device management is part of Zoom's classic OAuth scope `phone:master`, which views and manages all sub accounts' Zoom Phone information. The list appears in `classic-scopes.md` in the Zoom plugin of Anthropic's knowledge-work-plugins repository. Add a device, List devices, Sync deskphones and List Smartphones handle inventory. Firmware is covered by List updatable firmwares and by firmware update rules, for example Add a firmware update rule and Delete firmware update rule. Provision templates appear in entries such as Add a provision template and Update provision template of a device. For buttons, there is Batch update line key position and settings information.